Nineteen Claude models can be used to compare token use and time across effort levels. Grouped by family, they are Opus (claude-opus-5-6, claude-opus-5-5, claude-opus-5, claude-opus-4-8, claude-opus-4-7, claude-opus-4-6, claude-opus-4-5-20251101), Sonnet (claude-sonnet-5-6, claude-sonnet-5-5, claude-sonnet-5, claude-sonnet-4-6), Haiku (claude-haiku-5-5), Fable (claude-fable-5-2, claude-fable-5-1, claude-fable-5) and Mythos (claude-mythos-5-2, claude-mythos-5-1, claude-mythos-5, claude-mythos-preview). All are listed as supported for Anthropic's Claude API effort comparison example, though a model may lack some levels.